**My error handler treats any 409 from the memory endpoints as "already exists." A reviewer flagged it. Why?**

Your reviewer is right, because the Claude Managed Agents memories API (beta header `agent-memory-2026-07-22`) returns `409` for two separate conditions.

| Error | Operation | Meaning |
| --- | --- | --- |
| `memory_path_conflict_error` | CreateMemory | The `path` is already in use |
| `memory_precondition_failed_error` | UpdateMemory | The `content_sha256` precondition did not match |

Only the first means "already exists," and it comes with `conflicting_memory_id`, which identifies the memory occupying the path. The second arises when an update carried `precondition: {"type": "content_sha256", "content_sha256": ...}` and the hash was a mismatch. Branch on the error name as well as the status code, or a rejected update will be reported as a duplicate.